The Tella connector, which links the video recording tool Tella to Claude, accepts cutting requests written in ordinary language. A user can ask Claude to trim a clip, or can quote words from a video's transcript to have that section cut. Removing silences and filler words is another available request. The connector's marketplace listing also gives a larger example: asking Claude to tighten a 10-minute recording into a 2-minute cut.